Monday's inventory export at a veterinary clinic group looked half empty. Every Claude plugin had a row, and the request had succeeded, yet the friendly names and descriptions were blank. The developer suspected his parser.

The export calls the Plugins API for Claude Enterprise organizations, using an Enterprise Admin API key with the `read:plugins` scope:

```
GET /v1/organizations/plugins
```

His organization uses a customer-managed encryption key, and that key was unavailable. In that state, reads and lists normally still succeed, but the five fields encrypted with the key come back as `null`: `display_name`, `description`, `manifest_version`, `release_notes`, and `components`. All other fields are returned as usual, which explains why the rows were otherwise intact.

The parser needs only to accept `null` in those five places. It should also handle a `503`, which these requests can return during the outage. Restoring the key brings the values back.